Which Claude Opus version should an architecture firm's specification checker use for its quarterly sweep through old project files? The developer has no deadline tighter than a day and wants the lowest price among Opus models.

The Message Batches API handles this kind of asynchronous bulk work, and two versions share its cheapest Opus rate. Claude Opus 5.6 and Claude Opus 5.5 cost $2 / MTok input and $10 / MTok output (MTok means one million tokens). Claude Opus 5, along with Claude Opus 4.5, 4.6, 4.7 and 4.8, costs $2.50 / MTok input and $12.50 / MTok output.

A sweep of 6 million input tokens and 1 million output tokens works out to $22 at the lower batch rate and $27.50 at the higher one. To get the lower rate, the developer sets `model` to `claude-opus-5-6` or `claude-opus-5-5` in each request's `params`.